**Keeping an MCP Registry signing key in Azure**

A publisher who wants to prove domain ownership to the official MCP Registry with a key held in Azure needs a vault containing an ECDSA P-384 signing key, whether the proof will be a DNS TXT record or a file served over HTTP. Sign in and pick a subscription, make a resource group, put a vault inside it, and finish with `az keyvault key create` and `--curve P-384`. The Registry is in preview, so breaking changes or data resets may occur.

```bash
MY_SUBSCRIPTION="subscription name or ID"
MY_RESOURCE_GROUP="MyResourceGroup"
MY_KEY_VAULT="MyKeyVault"
MY_KEY_NAME="MyKey"

az login
az account set --subscription "${MY_SUBSCRIPTION}"
az group create --location westus --resource-group "${MY_RESOURCE_GROUP}"
az keyvault create --name "${MY_KEY_VAULT}" --location westus --resource-group "${MY_RESOURCE_GROUP}"
az keyvault key create --name "${MY_KEY_NAME}" --vault-name "${MY_KEY_VAULT}" --curve P-384
```